# Five wrong assumptions about upgrading to Claude Fable 5.2 or Claude Mythos 5.2

**"Any organization that can call Claude Opus 5 can call Claude Fable 5.2."** Claude Opus 5 is offered under a legacy zero data retention (Legacy ZDR) arrangement. Claude Fable 5.2 needs 30-day data retention and is excluded from Legacy ZDR unless Anthropic gives express authorization. On the Claude API, an organization or workspace lacking 30-day retention receives a 400 `invalid_request_error`.

**"Forcing a tool call still works."** The `tool_choice` values `any` and `tool` are valid on Claude Opus 5. Claude Fable 5.2 refuses both with a 400 error.

**"Fast mode costs what it did."** Per million tokens, fast mode on Claude Opus 5 is $10 USD for input and $50 USD for output. On Claude Fable 5.2 it is $16 USD and $80 USD. Claude Mythos 5.2 matches the Claude Fable 5.2 fast mode price on the Claude API.

**"`speed: "fast"` can be copied to any configuration."** In Claude Managed Agents, the setting has to be removed when an agent moves to Claude Fable 5.2 or Claude Mythos 5.2. It also comes out when the "Availability of fast mode" list omits the destination model.

**"There is only one model string to change."** Going from Claude Mythos 5 to Claude Mythos 5.2 means replacing `"claude-mythos-5"` with `"claude-mythos-5-2"`. A setup that uses the advisor tool, which is in beta, names a second model. When Claude Mythos 5.2 is the executor, the model that carries out the task, the advisor's `model` has two permitted values: `claude-mythos-5-2` and `claude-fable-5-2`.